**`availableModels`, `allowedProviders`, and `strictKnownMarketplaces` in parent settings**

`availableModels` (the model list), `allowedProviders` (the API provider allowlist), and `strictKnownMarketplaces` (the plugin marketplace allowlist) aren't covered by Claude Code's five `allowManaged*Only` locks. Claude Code honors each one from parent settings, which the launching app passes in, when the winning managed source leaves that key unset. For `allowedProviders` this requires Claude Code v2.1.285 or later, and for `strictKnownMarketplaces` v2.1.282 or later. A fleet that restricts any of these sets the key in its winning managed source.